An always-allow archiving server, an Inference hooks endpoint that captures transcripts without blocking them, should work in a fixed order: respond first, persist second. It sends `{"action": "allow"}` and only then writes the frame, the request Anthropic delivered, to storage. Answering before persisting keeps the server's round trip out of the user's critical path. Inference hooks are available only to Claude Enterprise organizations.